**Fixing a `[claude-code:unrecognized_model]` line for a new or mistyped model**

The `[claude-code:unrecognized_model]` line names a model ID that the installed Claude Code version doesn't recognize. If that ID belongs to a model newer than the installed version, run `claude update`. If it is a typo, correct it in whichever model setting or alias variable holds it. The line's `query_source` field, which gives the request path, helps locate the mistake: a value starting with `agent:` means the fix belongs where the subagent's model is set.